**For The Research Desk, my understanding is that you keep the first simple agent and upgrade it, instead of replacing it with a new one. Correct?**

Correct. In *The Research Desk*, the Code with Claude workshop in `research-desk/` of anthropics/cwc-workshops, you build an SEC-filings research desk on Claude Managed Agents behind a self-hosted Next.js console. You first wire up a bare agent yourself and say hello to it. Then you promote that same agent, through a versioned update, into a head of research. In that role it dispatches one analyst session per ticker by means of a custom tool, which your own server fulfils.